**Where Claude Code reads `denyInsteadOfPrompting`**

*I committed `denyInsteadOfPrompting: true` to our repo's `.claude/settings.json` so the whole team gets it, and nothing changed. Also, can I undo an org-wide `true` with `false`?*

Neither works. Claude Code (v2.1.319 or later) accepts `permissions.denyInsteadOfPrompting` from three sources only: user settings in `~/.claude/settings.json`, managed settings that your organization deploys, and the `--settings` flag. A repository can't set it on someone's behalf, so your committed value is not applied.

As for `false`, Claude Code treats it exactly like leaving the key unset. If any other accepted source sets `true`, calls that would have prompted are still denied. A `false` in your user file therefore doesn't cancel a `true` in managed settings.